# Troubleshooting: Claude Code prompts that appear or don't appear

**The trust dialog returns on every launch.**
The workspace trust dialog appears in an interactive session when you start Claude Code in a folder you haven't trusted. If you start directly in your home directory, your acceptance is held for that session only and never written to disk. No setting makes it persist. Launch from a project subdirectory instead, because there the acceptance is saved per directory.

**I trusted the folder, but an MCP server still needs approval.**
Model Context Protocol (MCP) servers listed in a project's `.mcp.json` have an approval prompt of their own. Some sessions skip it.

**A `-p` session showed no trust prompt.**
This is expected. A `-p` session displays neither the workspace trust dialog nor the `.mcp.json` approval prompt.

**My allow rule `Bash(git *)` exists, yet Manual mode asked anyway.**
Manual mode, in which Claude Code asks before edits and commands, also asks before any Bash command that it can't fully analyze. An allow rule that covers only part of such a command doesn't skip the prompt. Matching is also fail-closed, meaning that an unmatched command requires approval by default. Sandboxed commands in auto-allow mode can run without the prompt for unanalyzable commands.

**Accept Edits mode still asks about some commands.**
Accept Edits approves file edits and a fixed set of filesystem Bash commands, like `mkdir`, `touch`, `rm`, `mv`, `cp` and `sed`, only for paths in the working directory. On your computer, a path out of scope prompts, and so does any other Bash command that isn't read-only.